Because a PowerPoint template's slide master handles formatting, bullet characters should not be typed into slide text by hand when content is filled in. In python-pptx, a paragraph added to the text frame `tf` gets plain text plus a level, where level 0 is a header and level 1 is a bullet.

```python
p = tf.add_paragraph()
p.text = text
p.level = level
```

The instruction against manual bullets is part of the SKILL.md template filled in by ppt-template-creator, a skill in Anthropic's anthropics/financial-services GitHub repository.